**Q: Does `CLAUDE_AUTOCOMPACT_PCT_OVERRIDE` govern everything in a Claude Code cloud session? I assumed it applied across the board.**

Not in Anthropic-hosted cloud sessions. Claude Code 2.1.323 (November 12, 2026) narrowed the reach of `CLAUDE_AUTOCOMPACT_PCT_OVERRIDE` there. The variable stopped applying to auto-memory extraction, and in some sessions it also stopped applying to the `/btw` command. The main conversation still follows the value you set. The `/btw` exclusion isn't universal, since it covers some sessions only, and the whole change was described for Anthropic-hosted cloud sessions.